The ad-budget-pacing skill is part of Google Ads and Meta Ads Skills, PaidSync.ai's plugin in the Claude marketplace. As the listing describes it, the skill projects where ad spend will land by the end of the month and compares that projection with an agreed budget. Its input is month-to-date daily spend exports from Google Ads, Microsoft, Meta or LinkedIn. It also proposes budget moves.